The live executor is the first part of the runner built by `/author-commerce-evals` in the commerce-builder Claude Code plugin. Each case gets one fresh agent, backend and memory store, driven with the case's turns. The executor writes a JSON outcome containing the transcript, tool calls with their results, `ui` events with payloads, the end state (cart and memory, or the change ledger) and per-turn timings. Cases run concurrently with client retries and backoff. An errored run never overwrites an existing recording, a case can run several trials against a pass threshold, and injection cases seed their hostile listing into an eval-time backend or overlay.